**Q: What triggers a Qlane test run?**

Two things do. Qlane's Claude marketplace listing states: "Runs start on a pull request or whenever you ask." A pull request is one trigger, and a direct request from the user is the other, so a team doesn't have to wait for a pull request to get a run going.

Qlane is a connector that runs an app and tests it in a real browser. Once a run has finished, the user can read what it found, including each failed case with what went wrong, the steps to repeat it and its evidence.